Every running agent instance has to run somewhere, and Claude Managed Agents (beta) offers a choice between a sandbox that you host on your own infrastructure and a cloud sandbox managed by Anthropic. That choice is not among the parts of the agent definition, which covers the model, system prompt, tools, MCP servers and skills. It belongs to a separate configuration known as the environment.